**Q: Brand-new M5Stack device, never flashed. Which m5-onboard command?**

For a fresh or unknown device, the m5-onboard skill in the cwc-makers plugin uses this default, run from the `onboard/` directory of the `moremas/build-with-claude` clone:

```
python3 scripts/onboard.py --apps buddy
```

It goes end to end through detect, identify, flash and install apps, and it assumes a Cardputer-Adv unless another `--variant` is passed. `onboard.py` is the main orchestrator. It drives the sub-scripts in order and handles the handoffs between them, which include waiting for reboots, capturing the MAC and reporting progress. The skill prefers calling `onboard.py` directly over stitching the sub-scripts together by hand, unless the user asks for a partial run.